**Q: I've shipped agents with the OpenAI Agents SDK, where I create an agent object inside my web server. Is a Claude Agent SDK agent hosted the same way?**

The model is different. The OpenAI Agents SDK and Google ADK are in-process SDKs, where an agent is an object you instantiate inside your web server. A Claude Agent SDK agent is a process: in Python, a running interpreter with the SDK loaded that talks to the Anthropic API. The benefit is that isolation becomes trivial, since one container equals one blast radius. The cost is that hosting becomes a distributed-systems problem rather than a pip install problem. Plan for spawning containers, routing requests to the right one, managing their lifecycle and persisting sessions.